Work that runs without you is the furthest stage of learning Claude Cowork, and it relies on scheduled workflows and multi-step automations. One stage earlier, learners use connectors, plugins and skills to build a fetch-or-produce pattern they can repeat. Beginners write a prompt that stands on its own and check the result, practicing the initial prompt, model selection, embedded questions and output review. From beginner onward, Anthropic's Claude Cowork curriculum names these durability levels Basic, Middle and Lasting.